A Microsoft Foundry customer may need the full set of Claude API features, or a Claude model that has not yet arrived on Azure, where the offering started with Claude Opus 4.8 and Claude Haiku 4.5 and core capabilities. In either case, Anthropic's guidance is to choose the option that was previously the Foundry preview. That option is now called "hosted on Anthropic."